`{{USER_QUERY}}` is the template placeholder that stands for the end user's question in Anthropic's AcmeBot role prompting example for Claude. It appears at the top of the user turn, wrapped in XML tags and preceded by a sentence that says what it is:

```text
Here is the user query for you to respond to:
<user_query>
{{USER_QUERY}}
</user_query>
```

The rules for interaction and the situation guidelines come after this block in the same turn.